**I moved half of my PDF Skill into extra Markdown files. How do I tell Claude they exist and when to open them?**

Mention each bundled file in `SKILL.md` by its relative path, and state the condition for reading it. Anthropic's example PDF Agent Skill does this in the overview of `pdf/SKILL.md`:

```markdown
For advanced features, JavaScript libraries, and detailed examples, see ./reference.md.
If you need to fill out a PDF form, read ./forms.md and follow its instructions.
```

Here `./reference.md` points to `pdf/reference.md`, which holds advanced features, detailed examples and additional libraries that the main instructions don't cover. `./forms.md` points to `pdf/forms.md`, the file to read when a PDF form has to be filled out. Claude loads bundled files like these only when they are needed.